# Deciding where each note belongs in an agent-sdk-workshop README

Authors documenting a new agent for the anthropics/agent-sdk-workshop repository often start with scattered notes. After the title and description, the repository's README template has four sections to sort them into: "The scenario", "How to run", "What to tinker with" and "The edge case to watch".

**Notes about the mock data or the job itself** go in "The scenario". It describes the contents of the data and the situation the agent is handling. Put here what a human in this role would have open on screen and which decision that person is trying to make.

**The launch command** goes in "How to run". Agents documented with this template are started as follows, with `<name>` replaced:

```bash
./workshop breakout <name>
```

**An idea about changing the agent's parts** goes in "What to tinker with", under "Component selection". The template suggests two such experiments: add a sub-agent and check whether a specific thing improves, or take away a tool category and see what breaks.

**An idea about changing the agent's instructions** also goes in "What to tinker with", but under "The system prompt". State the specific thing to tune and attach a question, such as "what changes?" or "does being explicit help?"

**A situation where the obvious move is wrong** goes in "The edge case to watch". That section contrasts the behavior of a lazy agent with that of a well-prompted one, and it says where in the data the signal is hidden.

A note about mock data can fit two places. General contents belong in "The scenario", while the buried clue that overturns the obvious answer belongs in "The edge case to watch".